**Decision guide: when sales data is hard to reach**

The content-strategy skill, part of Anthropic's Small Business plugin, needs sales history before Claude can write a 30-day content brief. Its instructions cover several obstacles.

**Is PayPal returning a rate limit?** Claude fetches PayPal merchant transactions with `list_transactions`. On a rate limit it waits 30 seconds and tries one more time. If the second attempt is also blocked, it offers a choice: "PayPal is rate-limited. Would you like to switch to QuickBooks or Square instead, or I can continue with historical data I already pulled?"

**Is the source Square?** A location ID is required before anything else. Claude calls `make_api_request(service="locations", method="list")` to find the available locations, and then fetches orders location by location.

**Is nothing connected at all?** The skill still runs, and calls this "a supported path — not a degraded one." Claude asks the owner to export and upload the sales history, using the wording the owner will actually see on screen. Each export should cover the last 90 days:

| App | Where to go | Format |
|---|---|---|
| QuickBooks | Reports, then "Sales by Product/Service Detail" | Excel or CSV |
| PayPal | Activity, then Download, "Completed transactions" | CSV |
| Square | Reports, then Item Sales | CSV |

Product name, date, revenue and usually quantity appear in any one of these files, which is all the analysis step needs.

**Is there only an informal record?** The owner can paste a list of what sold and approximately when. Claude accepts it and runs the analysis, while stating plainly that the read is rougher.